**Which skill in the Automations.app Canva plugin checks whether a design is accessible?**

That is canva-accessible-layout, one of the skills in the Canva Design Skills - Automations.app plugin on the Claude marketplace. Automations.app describes its job as "Audit Canva layout for readable text, contrast, structure and alternatives." So the audit looks at four things in a Canva layout: whether the text is readable, the contrast, the structure, and alternatives. Accessibility is one of the areas named in the plugin's description of its twelve independent workflows. For broader critique of a design, the same plugin has a separate skill, canva-design-review, which gives specific, prioritized and actionable feedback.